An engineer building a writing assistant for a specialized field keeps getting stiff, mechanical drafts that miss the subject's finer ideas. He wonders if other teams in demanding niches have hit the same wall with their first choice of model.

Pulpit AI did. The company, whose tool turns sermons into content for pastors, originally used a different LLM (large language model) before adopting Claude. According to Anthropic's case study, that earlier model didn't fully meet the unique needs of faith-based content creation. Two shortcomings are named: it struggled to parse complex theological ideas, and it often produced robotic-sounding content.

The earlier model is not identified by name. Pulpit AI's response was to try Claude, at the suggestion of its CTO, Andy Waters, and the company went on to integrate Claude Sonnet.